The `filename` field that the Compliance API returns for a Claude Enterprise file, like the name decoded from `filename*` in the `Content-Disposition` header, should be treated as untrusted input. Apply three rules before using either as an output path. Keep only the base name. Permit only characters that are safe on your filesystem. Refuse any name whose first character is `-` or `.`.